Reorganizing a documentation folder has Hana pressing Yes dozens of times in Claude Code, once for a rewritten page, again for a new directory, again for a moved file. She has started keeping a finger on the key without reading.

The `acceptEdits` permission mode suits this job. A permission mode controls how Claude Code approves tool calls, and this one automatically accepts file edits along with common filesystem commands such as `mkdir`, `touch`, `mv`, and `cp`. The automatic acceptance covers paths in the working directory or in `additionalDirectories`. Hana's docs folder sits inside her working directory, so the rewrites and moves there go through without prompts. If she wants every new session to begin this way, she sets `defaultMode` to `acceptEdits` in a Claude Code settings file.